The `build-zoom-team-chat-app` skill, part of the Zoom plugin for Claude in Anthropic's `knowledge-work-plugins` repository, gives four notification use cases for Zoom Team Chat: CI/CD build notifications, server monitoring alerts, scheduled reports and system health checks. Under a separate heading for workflows it gives another four: approval requests, task assignment, status updates and form submissions. These are two of the skill's four use-case categories, the others being integrations and automation.